# Design note: why the runner pins git settings for lifecycle hooks

Claude Code self-hosted environments (public beta on Team and Enterprise plans) let operators attach lifecycle hooks to the runner that executes cloud sessions. Two of those hooks, `checkout` and `post-session`, carry the session's access token in their environment, and the git they invoke reads files that sessions can write, such as `~/.gitconfig` and a checkout's `.git/config`. Several git settings name programs to execute, so those files need neutralizing.

## Mechanism

From Claude Code v2.1.280, the runner places git settings in the hook's environment before either hook starts. They arrive as `GIT_CONFIG_COUNT`/`GIT_CONFIG_KEY_n`/`GIT_CONFIG_VALUE_n` pairs and as git environment variables, which git ranks above every configuration file. The session's own git isn't affected.

## Program-running settings that get pinned

- **`core.hooksPath`** defaults to `/dev/null`, so neither `.git/hooks` nor a hooks directory named in `~/.gitconfig` runs. An operator can supply a path by exporting a key/value pair in the runner's environment. A value in the system git configuration is honored only if the runner's user can't write that file, the directory it points to, or the hook files inside. An ignored value produces a startup `[runner:warn]` line giving the value and the reason.
- **`core.fsmonitor`** is empty, so no monitor program from a configuration file starts.
- **`gpg.program`, `gpg.openpgp.program`, `gpg.x509.program` and `gpg.ssh.program`** hold paths chosen by the runner and never come from a configuration file.

## What remains open

Anything the runner doesn't set is still read from every configuration file, session-writable ones included. Credential helpers, `url.*.insteadOf` rewrites and filter drivers fall in this group. A helper or filter driver named there executes with the hook's privileges, and such configuration can redirect a push, even one whose URL the hook passes on the command line.